`transcript_page_read_limit_exceeded` is the error code for the Claude Compliance API's "transcript page too large" 400, delivered in `error.details.error_code`. It can occur for a page of a very large session, and only `GET /v1/compliance/apps/sessions/local/{session_id}/messages` returns it. That endpoint reads transcripts of local sessions, which run on users' machines. Because the error shares the type `invalid_request_error` with the other 400s, match on the code. The message text might be reworded.